**The check steps for Claude Enterprise MCP tunnels come in Helm and Docker Compose flavors. Argo CD syncs ours. Which flavor is mine?**

Use the Helm one. For an install done with Argo CD or `kubectl apply`, including Kustomize, follow the Helm instructions wherever your tool has no instructions of its own, unless a step says otherwise. If a step does give Argo CD instructions, use those.

The pod check, for example, is the Helm command, and each pod should show `2/2` under `READY`:

```bash
kubectl -n mcp-tunnel get pods -l app.kubernetes.io/component=gateway
```

The Helm commands assume the name `mcp-tunnel`. If your install has another name, use it in place of `mcp-tunnel` in each step and command, including on linked pages.